A climate-modeling group has settled on Claude Mythos 5.2 for its analysis notebook assistant, with Claude Fable 5.2 as the alternative. Sessions involve many follow-up steps, and a homemade script currently trims the history. The university buys through Microsoft Foundry and has not yet chosen a hosting variant.

Threshold compaction can replace the script, since the API itself summarizes older context at a token threshold. For Claude Fable and Claude Mythos, versions 5.2, 5.1 and 5, it is supported on Microsoft Foundry (hosted on Anthropic), in beta through the Messages API. The supported list for Microsoft Foundry (hosted on Azure) has no Fable or Mythos model.

The group's model preference points to the Anthropic-hosted variant. Requests there add a `compact_20260112` edit in `context_management.edits` and the beta header `compact-2026-01-12`.